**A click failed, but it also popped open a new tab. Can the error result include my tab report so Claude knows?**

No. With the browser use tool (`browser_toolset_20260801`), the Claude API rejects a `browser_state` block, the structure that reports tabs and state changes, on any result marked `is_error: true`. A failed member call gets `is_error: true`, text saying what went wrong, and the echoed toolset name:

```json
{
  "type": "tool_result",
  "tool_use_id": "toolu_01D7FLrfh4GYq7yT1ULFeyMV",
  "toolset_name": "browser",
  "is_error": true,
  "content": "Error: ref_3 is stale or not found on the current page. Re-read the page to get fresh references."
}
```

The tab isn't lost. It gets no `tab_opened` entry, but it shows up in the `tabs` inventory of your next successful result. A download event from a failed call is likewise reported on the next successful result.